**Dropping the prose around Claude's JSON after the reply arrives**

In a Claude Cookbook example run on `claude-haiku-4-5`, a request for a JSON dict of athletes came back with an introductory sentence before the dictionary. Code can discard such text by keeping only what lies from the first "{" to the last "}" and parsing that span. Replies holding several JSON outputs defeat this approach and call for XML tags instead. The JSON mode recipe of March 3, 2024 calls the technique string parsing and implements it in Python:

```python
import json

def extract_json(response):
    json_start = response.index("{")
    json_end = response.rfind("}")
    return json.loads(response[json_start : json_end + 1])
```